**Q: Am I right that Anthropic's interview-prep skill keeps the list of things to assess fairly short, around half a dozen at most?**

Yes. The interview-prep skill in the human-resources plugin of anthropics/knowledge-work-plugins tells Claude to define 4-6 key competencies for the role, so six is the top of the range. It offers technical skills, communication, leadership and problem-solving as examples, and these four are illustrations, not a required list. The chosen competencies shape other parts of the interview plan: the question bank provides questions for each competency, and the scorecard rates each one.